Fetching every webhook endpoint is the default when the Anthropic Terraform provider lists them, and an explicit 0 has the same effect as giving no limit at all. To cap the count, supply a number as the upper bound on items fetched. The optional argument for this is `max_items` (type Number) on the `anthropic_beta_organization_webhooks` data source. The following setting retrieves everything:

```hcl
max_items = 0
```